Structured outputs suit tasks whose result has a known shape. The Claude Platform feature makes responses follow a schema, and its typical applications are these:

- Extracting data from text or from images.
- Sorting content into categories.
- Generating structured reports.
- Formatting API responses.

Pulling a name and an email address out of a sales email is an example of the first kind.